**We'd ship a 2-point gain, but the eval wobbles by more than that**

*Our team would adopt a new prompt for our Claude app if it gained 2 points. The baseline's noise floor is 4. Should we just start iterating and see?*

Hold off, because this eval can't detect the win you care about. The noise floor (the paired-difference confidence interval's half-width on the target metric, at the current number of cases and reps) must be no larger than the smallest improvement you would act on. Yours is double it. Three remedies are available before the first round: add reps, add cases, or switch to a finer-grained metric. Making that change now beats discovering after five rounds of hill-climbing that a 2-point gain was never going to be visible.